The `user.message` event delivers the task text to a Claude Managed Agents (beta) session. When the agent can start dynamic workflow runs (runs of a workflow the agent writes for work with many pieces), the client that follows those runs sends this event second, after the event stream is already open. In the Python SDK the send sits inside the stream's `with` block:

```python
with client.beta.sessions.events.stream(session.id) as stream:
    client.beta.sessions.events.send(
        session.id,
        events=[{"type": "user.message", "content": [{"type": "text", "text": task}]}],
    )
    for event in stream:
        print(event.type)
```

Here `task` holds the text of the request.